Hannah, a QA lead, switched on an option meant to keep Claude's comment on a pull request updated in place. It is not updating properly. Her workflow also passes in its own access credential for GitHub, which a teammate added months ago.

The two settings conflict. In Claude Code Action, the GitHub action that runs Claude on pull requests and issues, the `use_sticky_comment` feature only works with claude[bot] authentication. Comments appear as claude[bot] when the action uses its built-in authentication. When a workflow supplies a custom `github_token`, the action uses that token's authentication, and comments are posted under a different username. Sticky comments expect the claude[bot] username, so they won't update properly in that case.

Hannah should remove `github_token` from the workflow file unless her team is using a custom GitHub App. If the custom token stays, sticky comments won't update properly.